An MCP server behind a Claude Enterprise MCP tunnel should offer only the tools its purpose calls for, and making sure of that is up to the organization. Network access needs limits too, both for the proxy, which doesn't authenticate its caller, and for the MCP servers themselves. To stop unauthorized use of tools by traffic that has reached a server, the organization is also responsible for requiring OAuth on every MCP server.